**When the fix is a different workspace**

Sometimes a refusal comes from where you made a change. If Anthropic rejects your attempt to enable Enterprise Frontier Safeguards (EFS) or to disable Anthropic Human Review on Claude Platform, look at which workspace you targeted. Neither change is allowed on the Default Workspace, so apply it to another workspace instead.